A 400 error on a Claude request from a HIPAA-enabled organization can come from one beta header: `thinking-display-titles-2026-12-01`. Thinking as such is not the cause, because Claude's reasoning before an answer is eligible for HIPAA readiness. The header belongs to a related beta capability that supplies a brief status line during that reasoning. It is called thinking titles, and it falls outside HIPAA eligibility.